**`group_by` on the Python cost call, Usage and Cost Analytics API (beta)**

`group_by` lists the dimensions that define each row returned by `client.beta.organization.analytics.cost.list`. The call below passes seven of them with `time_bucket_width="1d"`, which yields one week of daily cost per workspace, model, service tier, context window and inference geo, further split by cost type and token type. Each row exposes its bucket start as `row.starting_at`, its dimension values on `row.group`, and its cost as `row.cost.amount`. The Python SDK adds the beta header and fetches later pages itself, so `limit=1000` sets only the page size.

```python
import anthropic

client = anthropic.Anthropic()

rows = client.beta.organization.analytics.cost.list(
    starting_at="2026-09-01T00:00:00Z",
    ending_at="2026-09-08T00:00:00Z",
    time_bucket_width="1d",
    group_by=[
        "workspace_id",
        "model",
        "service_tier",
        "context_window",
        "inference_geo",
        "cost_type",
        "token_type",
    ],
    limit=1000,
)

for row in rows:
    print(row.starting_at, row.group.model, row.cost.amount)
```